The Agent SDK monthly credit is a separate allowance that eligible users on Claude Pro, Max, Team, and Enterprise plans can claim starting June 15, 2026. It applies only to Claude Agent SDK usage, a category that includes the `claude -p` command and third-party apps built on the Agent SDK. The credit refreshes with the user's billing cycle. Claude Platform accounts that use an API key do not receive it and stay on pay-as-you-go billing.